Out of habit from other YAML files, the developer of a museum audio-guide backend starts writing each internal MCP server as a dash-prefixed item with separate name and URL fields. The proxy expects a different shape.

For MCP tunnels on Claude Platform (research preview), `routes` in `config/mcp-proxy.yaml` is a flat map and not a list. Every key is a subdomain, and its value is the upstream URL of the MCP server behind it. The reference config ships with one entry, `echo: http://hello-mcp:9000`, which points the `echo` subdomain at the sample MCP server. That entry can be swapped out, or kept with further routes beside it:

```yaml
routes:
  echo: http://hello-mcp:9000
  exhibits: http://exhibits-mcp:9000
```

Any MCP server listed here must be running and reachable from the host at the address given.